Deleting a session resource on Claude Platform on AWS is not stopped by an IAM deny on `Delete*`, and archiving a session thread is not stopped by a deny on `Archive*`. Denying `aws-external-anthropic:Create*` similarly fails to prevent sending events or adding resources. None of these writes map to `CreateSession`, `DeleteSession` or `ArchiveSession`. Any write to the events, resources or threads of an existing session, and `POST /v1/sessions/{id}` itself, belongs to `UpdateSession`.